An educator at the pK-12 level may want practical skill with AI that serves student learning without setting aside their own mission and values. Claude Academy offers a course with that goal, which builds AI fluency by way of the 4D Framework. The course to look for is titled "AI Fluency for pK–12 educators," and it sits in the Claude for K-12 collection.